**Q: How does an MCP server find out which protocol version a client speaks and what it supports? I assumed that gets settled once when they connect.**

In revision 2026-07-28 of the Model Context Protocol (MCP), it arrives with each request. All protocol metadata travels in the message body, and every request carries its protocol version and the client's capabilities in `_meta.io.modelcontextprotocol/*` fields. A server therefore reads those values from the body of the request it is handling. What you're describing matches earlier revisions, which set up a connection-scoped session with an `initialize` handshake. Under 2026-07-28 the metadata model is per request, and a client has to include those `_meta` fields every time, whichever transport carries the message.